When an agency talks about its entire Claude for Government deployment, covering every organization and every user, it is talking about the top level of a three-level hierarchy. That level is called the tenant. Only a few people manage it: a short list of tenant administrators. The two levels underneath are organizations (groups of users who share seats and policies) and the users themselves.